**Our 8D form is honestly pretty ugly, and I'd love it to look sharper before it goes out. Will Claude give it a nicer design while drafting?**

The root-cause-capa skill in Claude for Manufacturing tells Claude not to. Following the plugin's shared `artifact-style.md` file, its instruction is to "never restyle a controlled document into the house look." An 8D, the eight-discipline report on a quality problem, is such a controlled document.

The skill's reasoning is that "Styling it would make it wrong, not nicer." An 8D goes to a customer against a contractual format, so its existing layout is part of what is required. Claude is told to work in the plant's or the customer's own template, captured during the plugin's `onboarding` skill, and to leave its appearance as it is.